# Design note: parsing the Archive Agent response

Our dashboard calls the beta Archive Agent endpoint of the Claude API (`POST /v1/agents/{agent_id}/archive`) and shows a summary of the agent afterward. The endpoint responds with a `BetaManagedAgentsAgent` object, the representation of a Managed Agents `agent`. These decisions follow the shapes in Anthropic's sample 200 response.

**Read `type` in context.** The key appears at many levels with different values. At the top it is `agent`. Inside `execution_identity` it is `service_account`. Inside `model.effort` it is `low`. The parser therefore always uses the full path to a `type` key.

**Treat `model` as an object.** The model name `claude-opus-5-5` is at `model.id`. Its siblings are `effort` (`{"type": "low"}`), `inference_geo` and `speed`, which is `standard` in the sample.

**Split skills by origin.** Each `skills` entry carries `skill_id`, `type` and `version`. An Anthropic skill appears as `{"skill_id": "xlsx", "type": "anthropic", "version": "1"}`. A custom skill has `"type": "custom"` and an ID like `skill_011CZkZFNu9hAbo3jZPRgTmx`. Skill versions are quoted strings in the sample, whereas the agent's own top-level `version` is the number `1`.

**Show MCP servers by name.** An `mcp_servers` entry has `name`, `type` and `url`, and the sample's `type` is the string `url`. The dashboard prints the name next to the address.

**Surface the tool permission policy.** The sample `tools` entry is of type `agent_toolset_20260401` and has a `configs` array plus a `default_config`. We display `default_config.enabled` (`true` in the sample) and `default_config.permission_policy.type` (`always_ask` in the sample).